Code that splits, decodes or otherwise interprets a pagination value from Anthropic's Compliance API Activity Feed breaks a stated constraint: cursor values are opaque strings and must not be parsed. Page size is constrained as well. A request can ask for at most 5,000 activities per page, which is the maximum for the `limit` parameter, sent for example as `limit=5000`.